**I'm new to the claude-for-legal repo and noticed that a couple of plugins have no hooks file. That's expected, isn't it? I don't want to file a pointless issue.**

It is expected. In Anthropic's `claude-for-legal` repository, the hook configuration file `hooks/hooks.json` is missing in two plugins, and the repository's CLAUDE.md says plainly that "the missing files are not a bug." The reason it gives is that hooks are optional. Most plugins in the repository ship only an empty stub for that file anyway. CLAUDE.md includes the two absent files under "Things to leave alone," so there is no need to add `hooks/hooks.json` to those plugins for the sake of consistency.